Individual grades such as 10, 4 and 9 describe single responses, but a developer wants one number that describes the prompt as a whole. Adding those three grades and dividing by the number of questions gives (10 + 4 + 9) ÷ 3 = 7.66, as in the Claude Academy example. That figure, the average of the grader's scores over all dataset questions, is the objective measurement a prompt evaluation workflow produces for a Claude prompt.